SHA-256 digests are the recommended way to pin the images of an MCP tunnel stack on Claude Platform (research preview). Pinning goes together with tracking new proxy releases so that images stay updated. The logs of the tunnel stack need attention too, with alerts configured for warnings, for errors and for traffic patterns that look unusual.